# Worked example: finding plugins before and after a Claude Desktop update (Claude for Government)

Dana, an analyst who uses Claude Desktop in Claude for Government, wants to see which plugins (packages of skills, slash commands, and other capabilities) her administrators offer. Her copy of Claude Desktop is at least 18.35363.0 but earlier than 18.57950.0.

**Before the update.** No sidebar item is called **Plugins**, because versions earlier than 18.57950.0 label it **Customize**. Dana opens **Customize** and finds her plugins on the **Plugins** tab. Her version is also earlier than 19.9903.0, so she selects **Discover** to view the administrators' plugins. A teammate on a version earlier than 18.35363.0 needs one more click, the **Organization** tab inside **Discover**. On a version earlier than 2.2553.0, the label to look for would be **Browse** in place of **Discover**.

**After the update.** On 19.9903.0 or later, Dana selects **Plugins** in the sidebar and sees two lists together. **Your plugins** has what she has installed, and below it are the plugins her administrators have made available. She selects **Show all** next to the lower list to read it completely, and the same control sits next to **Your plugins**.

**Tidying up.** Dana opens an installed plugin to check what it provides. From there she can turn it off, turn it on, or remove it. She removes one that her administrators had set to install automatically, and on this device it stays removed.